**Q: Can someone paste a full curl command for attaching a Claude Tag Bundle to a Slack channel? I can't tell whether the fields need a wrapper object.**

In this request to the beta Claude Tag API's Attach Bundle endpoint, `type` and `slack_channel_id` sit at the top level of the JSON body, with no wrapper:

```bash
curl https://api.anthropic.com/v1/organizations/claude_tag/bundles/$BUNDLE_ID/targets \
    -H 'Content-Type: application/json' \
    -H 'anthropic-version: 2026-10-21' \
    -H 'anthropic-beta: experimental-claude-tag-2026-10-21' \
    -H "Authorization: Bearer $ANTHROPIC_API_KEY" \
    -d '{
          "slack_channel_id": "slch_01SvpyRQK3nN6eH9uhRA7n1q",
          "type": "slack_channel"
        }'
```

Set `BUNDLE_ID` to the Bundle's identifier, which starts with `capp_`. Swap in your own `slch_` value, which is the channel object's `id`, not Slack's `channel_id`. The channel must already be set up, since attaching never sets a channel up.